Rina's tooling parses Agent results in Claude Code and pulled each teammate's `name@team` address from `agent_id`. After an update, her report showed unfamiliar identifiers in that column. A hook she used for idle notifications had also become quieter.

Both effects come from Claude Code 2.1.290 (October 5, 2026). For an in-process teammate, that release changed `agent_id` in Agent results to hold the teammate's agent ID. The `name@team` address did not disappear; it stays in `teammate_id`. Rina fixes her parser by reading `teammate_id` wherever she wants the address and `agent_id` wherever she wants the agent ID.

The quieter hook is expected too. The same release stopped TeammateIdle hooks from firing from an in-process teammate's subagents or forks. Any logic of Rina's that counted on events from those subagents or forks needs adjusting.